Customer-inquiry-intake, a skill in the Claude for Manufacturing plugin, treats a request for quotation (RFQ) with multiple attachments as one inquiry containing several line items, never as several inquiries. Its intake form holds dates and quantities per line, because different parts in one package legitimately carry different ones. The skill also has Claude detect whether an incoming RFQ revises an earlier RFQ and, when it does, link the two rather than create a duplicate.